**Q: Can I call binder-gauntlet's mutant re-predictions a ΔΔG scan in my report?**

No. The binder-gauntlet skill in Anthropic's anthropics/life-sciences repository says not to present check A7 as a ΔΔG scan (a scan of binding-energy changes on mutation), because that needs Rosetta or FoldX. It also observes that single-alanine changes rarely move co-folding scores.

A7 has a different purpose. For the top designs, Claude proposes 2–3-residue hotspot knockouts or charge reversals at the designed interface and re-predicts the complexes, expecting confidence and pose to collapse. The output is a named binding-dead mutant for each lead, which the lab can use as a control.